**I saw a "$200 vs. ~$20,000" figure attached to Rocket.new. What is being compared there?**

That figure comes from Anthropic's case study on Rocket, the India-based company whose Claude-powered platform generates websites from a single prompt. It sets a traditional agency against Rocket for a comparable website project. Through an agency, the case study says, such a project might cost around $20,000 and take a month to deliver. On Rocket, it can be generated in roughly 15 minutes for about $200. All of these numbers are approximate, and the agency price describes what a project "might" cost. The case study presents the comparison as a measurable result of Rocket's engineering investment in Claude.